# Client registrations from plugin server sign-ins

Registrations add up at an authorization server when Claude Desktop on 3P users sign in to a plugin's MCP server outside Code: every user's first sign-in on each device creates a client, and signing in again after **Disconnect** creates another. Any registration limit, for instance an hourly one per network address, needs checking. Where client names are restricted, allow `Claude Code (plugin:<plugin-name>:<server-name>)`. A plugin named `sales` in `plugin.json` with a server named `crm` in `.mcp.json` needs `Claude Code (plugin:sales:crm)`.